The launch-your-agent skill, Anthropic's Claude Code skill for building on Claude Managed Agents, begins with a light open. It tells Claude to give a warm welcome, offer 2–3 examples and ask an open question, then let the founder explain before steering. Boundaries, meaning what the agent must never do, are raised only in context. After the iterative interview, the design is read back as a brief with a primitives table, a v1/v2 section and an eval table, and the founder approves it via AskUserQuestion.